One helper function at a bike-rental company sends every Messages API request, whichever Claude model is chosen, and it always adds `thinking: {"type": "disabled"}` to skip the model's reasoning. Some calls succeed and others come back as 400 errors, with no obvious pattern.

The pattern is the model combined with the effort level, the `output_config.effort` value that sets how many tokens Claude spends:

- **Claude Opus 5.5 and Claude Sonnet 5.6:** disabled thinking returns a 400 error at every effort level.
- **Claude Haiku 5.5 and Claude Opus 5:** disabled thinking returns a 400 error at `xhigh` or `max`, and also when a per-message `output_config` changes the effort level mid-conversation.

The helper should add the field only for Haiku 5.5 or Opus 5 at `high` or below, in conversations whose level stays fixed. In every other case listed, it should leave `thinking` out.